**Code review question: my branch on Claude Enterprise spend limit scope types raises an exception in the default case. Good defensive practice?**

Not for this field. The Spend Limits API's scope types are an open set, so your code should expect values beyond the four known ones: `user` (a per-user override), `seat_tier`, `rbac_group` and `organization`. These are the levels that a member's effective spend limit can resolve from, reported in `source` on each row of `GET /v1/organizations/spend_limits/effective`. Change the default case so that an unrecognized value falls through and processing continues. Raising there would stop a run over your whole Claude Enterprise member list because of one unfamiliar row. Handle the four values you know, and let anything else pass without failing.